Dev, an integrations developer at a travel agency, needs a list of the outside MCP servers that the company's booking agent connects to. He reads the agent with the `anthropic_beta_agent` data source of the Anthropic Terraform provider (public beta), which retrieves a Claude Managed Agents agent. Its read-only `mcp_servers` attribute is a list, and each entry holds a nested attribute called `url`. Inside it are two Strings: `name`, and another `url`, which is marked Sensitive.

```hcl
data "anthropic_beta_agent" "booking" {
  agent_id = var.agent_id
}

output "first_server_name" {
  value = data.anthropic_beta_agent.booking.mcp_servers[0].url.name
}
```

The repeated name can trip him up: the address itself is at `mcp_servers[0].url.url`, and only that field carries the Sensitive marking.